Losing access to Anthropic's Pricing page partway through a cost review does not force anyone to guess at Claude API prices. An organization's billing history already holds the ingredients: cents spent and tokens consumed. Pull the cents from `GET /v1/organizations/analytics/cost`, pull the corresponding token counts from `GET /v1/organizations/analytics/usage` over an identical date range, and divide the former by the latter. Both endpoints belong to the Usage and Cost Analytics API, and the results are known as effective realized rates. Without these reports, current rates have to be requested from whoever owns the project.